The Claude API expects a credential on every request. That credential identifies the caller, which might be you personally or a service account belonging to your organization. For accounts and organizations in the Claude Console (`platform.claude.com`), code that calls Claude, for example to send a message, has four authentication methods: CLI sign-in, Workload Identity Federation, App Attest and a Developer API key. The place where the code runs decides which method fits.